**Cutting off apps that a contractor connected**

At a game studio, an engineer is scripting incident response. A contractor's account looks compromised, and the contractor had signed in to Claude Code and a third-party app through the studio's Claude Enterprise organization. The engineer's current plan is to ask the contractor to log out of each app by hand.

The Admin API member sign-out endpoint, in beta for Claude Enterprise, removes that dependence on the contractor. `POST /v1/organizations/users/{user_id}/sign_out` ends the OAuth tokens issued for this organization, whichever app holds them. OAuth tokens are what keep those apps signed in, so Claude Code and the third-party app must sign in again.

The request takes no body, and it needs a `write:members` key and the header `anthropic-beta: admin-user-sign-out-2026-10-08`. A token almost always stops working at once, and within an hour at most, so the script should allow that hour before treating an app's continued access as a failure.